**Getting on-brand output from Claude**

Making Claude's work look and sound like a particular company is the stated purpose of one plugin in the Claude marketplace. That aim covers two things: the appearance of what Claude produces and the way it sounds. The plugin's tagline puts it in five words, "Make everything Claude creates on-brand". The plugin is named Brandfetch, and its marketplace listing is at claude.com/marketplace/plugins/brandfetch.